Signing in with Claude (beta) helps with acquisition, sign-up completion, and account consistency. For acquisition, people sign up from inside Claude when they add a connector that has a Verified listing. For completion, drop-off at sign-up falls because new users bring their Claude account and don't create a separate login. For consistency, the same account works from the connector and from the developer's app or website.